IP allowlist changes are not guaranteed to be instant: once saved, they can take up to 15 minutes to apply. That window holds for both Claude Platform and Claude Enterprise organizations using this beta feature, which limits covered requests to listed IP ranges. Claude Enterprise has three cases where the wait can run longer than that: connections that are already open, the Office add-ins, and Remote Tools.